Watching an agent grade 400 photo descriptions for a stock-image marketplace, a developer notices that the count of busy helpers climbs to 64 and stays there. She suspects a stalled queue in her own code and starts writing a throttle.

What she sees is normal for Claude Managed Agents (beta). The agent started a dynamic workflow run, the mechanism for work with many pieces, and each helper is a thread: a separate event stream with its own conversation history. Today one run can have 64 threads working at once. At that point the run creates no more threads until one finishes, so the plateau comes from the server and not from her code.

The limit is server-set and not configurable. The API also doesn't promise the number 64, so her dashboard and time estimates should count the threads they observe instead of hard-coding it.